**Decision guide: should an MCP server use Sampling for its model calls?**

Sampling is the Model Context Protocol (MCP) feature through which a server requests LLM completions via the client. Its appeal was that the server needed no API keys while the client controlled model access, selection and permissions. Protocol version `2026-07-28` deprecated it (SEP-2577), which changes the answer for most projects.

*You are building a new server or client.* Leave Sampling out. New implementations SHOULD NOT adopt the feature. A server that needs model output can integrate directly with an LLM provider's API, the same route recommended for migrations.

*You maintain an implementation that already uses Sampling.* Plan a migration. Existing implementations SHOULD move to integrating directly with LLM provider APIs.

*You need to know how long you have.* Under the MCP feature lifecycle policy, Sampling remains in the specification for a minimum of twelve months after the release of the `2026-07-28` revision. After that it is eligible for removal. Twelve months is a floor, not an announced removal date.

*Your sampling requests set `includeContext`.* This parameter governs whether context from MCP servers goes into the prompt. Its values `"thisServer"` and `"allServers"` carry a deprecation of their own (SEP-2596) and will be removed no later than Sampling itself, so they could go sooner. Servers SHOULD avoid both values. Omitting the parameter is enough, because it defaults to `"none"`. A server SHOULD NOT send either value unless the client has declared the `sampling.context` capability.